Segment, a third-party analytics service, received Claude for M365 usage events from Anthropic's server until September 23, 2026. Those events included the text of rating comments and any job role that a user typed during onboarding or in a later survey. Usage events from the add-in now go to Anthropic rather than to a third party.